**Q: I'm getting a 400 with `mcp_server_name_invalid` on `claude-opus-5-6`. My server is named `localhost:8080`, and the toolset references it correctly. What's wrong?**

The colon is the problem. On Claude Opus 5.6 and Claude Sonnet 5.6, the MCP connector (the beta Messages API feature for remote Model Context Protocol servers) comes with an additional check on server names. The API rejects a name that is empty, is too long, or includes an unsupported character, and the colon is one of those. The error message gives the limits.

The check extends beyond the `mcp_servers` array. It also covers server names in `mcp_tool_use` blocks, the records of Claude's MCP tool calls, when you send them back. To rename a server in a running conversation, follow the migration guide for Claude Opus 5.6 or Claude Sonnet 5.6.